# Design Note: What Goes Where in a Claude Tool Definition

This note covers how to divide information in a tool definition for Claude on Amazon Bedrock, using a `get_weather` tool as the reference case. The definition is a `toolSpec`, the structure that presents a developer's function to Claude.

**When to use the tool.** The name and description at the top help Claude understand when the tool applies. A good description states three things: what the tool does, when to use it and what it returns. The target length is 3-4 sentences. The `get_weather` description follows this pattern. It explains the tool's job, says when to use it, and names the data that comes back: temperature, conditions and humidity.

**How to call the tool.** The second part is the JSON schema that describes the function's arguments in detail. In `get_weather` it is the `inputSchema`, which has a required string named "location". Specific examples of valid location formats, such as "London,UK", show Claude how the value should be written.

**Why the format is spelled out.** The schema acts as a contract between the developer's code and Claude. When Claude chooses to use `get_weather`, the contract tells it exactly what to supply, a location, and in what format, a string like "London,UK". Reliable, effective tool use rests on this clear communication between the two sides.